Treating a vendor deposit as an expense causes two errors: the month is understated, and the amount is double-counted when delivery arrives. To avoid both, money paid to a vendor up front, whether a deposit or a prepayment, is coded as prepaid or vendor deposit. That treatment and its rationale come from the coding rules that Claude follows in the ap-processor skill of Anthropic's small-business plugin.